Marcos is a nurse who sets money aside in small savings pots and checks his balance between shifts. He likes the idea of an AI agent handling some of this, but he wants to know whether he would still have the final say.

PicPay's listing on the Claude marketplace addresses that point. In Portuguese it says: "Permita que seus agentes realizem operações, gerenciem cofrinhos e consultem saldos em tempo real, mantendo você sempre no controle com aprovação via celular."

According to PicPay, then, the plugin lets a user's agents carry out operations, manage "cofrinhos" (piggy banks) and check balances in real time. The same sentence states how control is kept: the user stays in control through approval on their mobile phone. For Marcos, PicPay's stated answer is that approval happens on his own phone.